Get RBAC Group Default Claude Code Managed Settings is an endpoint in Anthropic's beta organization API, called with the GET method:

```
GET /v1/organizations/claude_code/managed_settings/rbac_group_default
```

It retrieves the default Claude Code managed settings. In `rbac_groups` mode, these defaults are what a member receives if that member belongs to no RBAC Group in `rbac_group_order`.